Anjali runs the platform for a chain of bicycle shops. Her parts-catalog MCP server lives on `*.azurewebsites.net`, a domain her Microsoft Entra ID tenant hasn't verified, and she needs its URL registered so that staff can connect it to Claude as a connector. She wants neither a new domain, nor a second app registration, nor a move away from v1.0 access tokens.

The `use_guid` option fits. Before adding the MCP server URL as an Application ID URI, she adds the `aud` optional claim with the `use_guid` property to the API's app registration, as described in Microsoft's "Secure a Model Context Protocol (MCP) server with Microsoft Entra ID". From then on, `aud`, the token's audience, is the API app's Application (client) ID in every access token. Anjali must first confirm that every service that validates these tokens accepts that ID.